A user who steps away for ten minutes and then sends another question has passed the window that an application should count on for a conversation kept by the Claude Messages API. Expiry should be planned for at 5 minutes after the last stored response, and deletion happens no later than 1 hour after last use. These limits belong to message threads, the beta feature in which later requests send only new messages.